**Reading or changing a single vault in the Claude API**

Changing an existing vault in the Claude API takes a POST request with the vault's identifier in the path: `POST /v1/vaults/{vault_id}`. Fetching that one vault takes a GET request to the identical path, `GET /v1/vaults/{vault_id}`. Only the HTTP method separates the two calls. In the beta Vaults API, they are called Update a Vault (POST) and Retrieve a Vault (GET).